**Briefing: the returns tools in AfterShip Post-Purchase**

*The product.* AfterShip Post-Purchase appears in the Claude marketplace as a plugin. It links a user's AfterShip data to Claude so that work on shipments and returns can be done by chatting. The tagline on its listing reads "Track shipments and returns with AfterShip context."

*The share given to returns.* The listing names 22 tools, and 15 of them have "return" or "returns" in the name. Nine deal with returns and their workflows, and six deal with allowlists and blocklists.

*Returns and workflows.* Grouped by name, the nine are:

- Listing and fetching returns: `list_returns` and `get_return`.
- Deciding on a return: `approve_return` and `reject_return`.
- Later handling: `receive_return_items` and `resolve_return`.
- Commenting: `add_return_comment`.
- Workflows: `get_return_workflow` and `list_return_workflow`.

*Allowlists and blocklists.* The other six form two parallel sets, so that every allowlist tool has a blocklist counterpart that begins with the same verb:

- Add: `add_return_allowlist` and `add_return_blocklist`.
- List: `list_return_allowlist` and `list_return_blocklist`.
- Remove: `remove_return_allowlist` and `remove_return_blocklist`.

*Spelling to note.* Among the 15, only `list_returns` uses the plural "returns." The workflow listing tool is written in the singular, `list_return_workflow`, and so are `list_return_allowlist` and `list_return_blocklist`.